Most turns in a spreadsheet-modelling assistant are quick formula fixes, but now and then a user asks for a full scenario analysis. The developer wants more effort from the model on those turns without paying to rebuild the prompt cache. Changing top-level `effort` between Claude API requests should be treated as starting the cache over.

A per-message effort change is the cache-preserving route, under one condition. It keeps the cache only where both the model and the `thinking` setting that the code sends accept it. In any other combination, the API returns a 400 error.

Before shipping, the developer should check the assistant's exact pairing of model and `thinking` setting against Anthropic's Per-message Effort documentation. If the pairing is unsupported, a top-level change costs least between conversations or on the first request after a compaction.